**Change review: federation values bound for the Admin API**

A platform team wants to send its Anthropic-side federation values to the Admin API instead of clicking through the Claude Console. Both routes are valid. The **Microsoft Entra** tile in the **Connect workload** wizard (at `platform.claude.com/keys/workload-identity`) creates a federation issuer, a service account and a federation rule, and the Admin API accepts the same values. This tenant runs Azure Kubernetes Service (AKS) pods on Entra Workload Identity and also has VMs using managed identities, all calling the Claude API with v2.0 tokens.

The proposed issuer:

```json
{
  "name": "azure-prod-tenant",
  "issuer_url": "https://login.microsoftonline.com/<TENANT_ID>/v2.0",
  "jwks": { "type": "discovery" },
  "max_jwt_lifetime_seconds": 7500
}
```

*Approved:* the `jwks` type. Microsoft Entra publishes an OIDC discovery document at the tenant-specific issuer URL, so `discovery` is the mode to use.

*Change requested:* set `max_jwt_lifetime_seconds` to `86400`. A tenant with both managed identity workloads and AKS pods needs that value to cover the two paths.

*Question:* the change description mentions a staging Entra tenant. It cannot share this record, since each federated tenant needs its own issuer.

The proposed `match` block of the AKS rule:

```json
"match": {
  "audience": "<APP_ID>",
  "claims": { "tid": "<TENANT_ID>" }
}
```

*Change requested:* add the managed identity's object ID as `oid` next to the tenant ID in `tid`.

```json
"match": {
  "audience": "<APP_ID>",
  "claims": {
    "oid": "9f8e7d6c-1a2b-3c4d-5e6f-...",
    "tid": "<TENANT_ID>"
  }
}
```

The two requests are linked. With `86400`, a leaked Entra token remains exchangeable for longer, and a tight `oid` match limits which identities can exchange a token. Note in the team's procedures that a leak is handled by disabling the federation rule.